**For simple lookups I'd like Claude Mythos 5.1 to skip its reasoning step entirely. Where's the off switch? I figured effort defaults to medium anyway.**

There is no off switch: Claude Mythos 5.1 uses adaptive thinking, and it is always on. Adaptive thinking means the model decides how much to think, steered by the effort parameter, so effort is your control for this.

The default also differs from what you assumed. On the Claude API, the effort parameter defaults to `high` for Claude Mythos 5.1. The `medium` default belongs to other models, such as Claude Opus 5.6, Claude Sonnet 5.6 and Claude Haiku 5.5. A Mythos 5.1 request that leaves effort unset gets `high`.